**When code keeps being rewritten**

Rotating a PDF is a task where the same code would otherwise be written again each time. When work repeats like that, or when a task demands deterministic reliability, the skill-creator guide in the plugin-dev plugin for Claude Code recommends storing executable code with the skill itself. The code can be Python, Bash or similar. For PDF rotation the guide names `scripts/rotate_pdf.py`, and the directory where such files belong is the skill's `scripts/` folder.